# Decision guide: a retention overrides 503 during a local session export

The Compliance API's local session endpoints cover sessions that run on users' machines. An export walks their results with a `page` cursor, and it may meet a 503 `overloaded_error` saying that the local-sessions index "cannot currently evaluate retention overrides". The API has not yet been able to evaluate a retention or data-handling setting that applies to one or more requested sessions. The state of the session's own organization, meaning its data and settings, drives this error, and server load does not. It can stay for an extended period, so parking the walk until it clears is the wrong choice on every endpoint.

## The message says `for this page`

The list endpoint failed, and there are two ways forward.

* **Come back later.** Start the listing over without `page`. Do not resume from a saved token: the API still accepts a list token more than 24 hours old, but it re-evaluates that token against the current retention boundary, and the resumed walk can skip sessions.
* **Work around the range.** Shrink the `created_at` window until the request succeeds, record the range you left out, and export that range separately on a later run.

The second option lets the current run export sessions outside the affected range.

## The message says `for this session`

The retrieve endpoint or the messages endpoint failed for one session. Skip that session ID, carry on with the remaining export, and try the session again on a later run.

On that return visit, drop the `page` parameter and read the transcript from its start. Cursors on the messages endpoint expire 24 hours after the walk's first page, which differs from the list endpoint, where an old token is accepted and re-evaluated.